**Q: Someone mentioned a 300K output figure for Claude. Do I just raise `max_tokens` on a normal call?**

No. The 300K ceiling belongs to the extended output beta, which raises a model's output maximum in batches. You need a batch request, that beta, and a model that supports it:

- Claude Opus 5.5, Opus 5, Opus 4.8, Opus 4.7 or Opus 4.6
- Claude Sonnet 5.5, Sonnet 5 or Sonnet 4.6
- Claude Haiku 5.5

Outside of batches with the beta, each of these nine models has a maximum of 128K output tokens. Newer doesn't imply supported here: the beta is not available for Claude Opus 5.6 or Sonnet 5.6.